**`credential_limit_exceeded`: message, status and remedies**

`credential_limit_exceeded` tells you that a Bundle has reached its credential limit. The Claude Tag API returns it with status `400` and the following text:

```text
the bundle holds as many credentials as it can
```

Either delete one of the Bundle's credentials before trying again, or use another Bundle for the new credential. The Claude Tag API is in beta and serves Claude Enterprise organizations only.